**When an `Edit` permission rule doesn't reach sandboxed commands in Claude Code**

Claude Code adds `Edit` allow and deny rules to its sandbox write lists, but on Linux and WSL2 a wildcard in such a rule works for sandboxed commands only if it is a trailing `/**`. The remedy is to spell out the paths. Put them, or their parent directory, in `sandbox.filesystem.denyWrite` for a deny rule or in `sandbox.filesystem.allowWrite` for an allow rule. To see which rules have this problem, run `/sandbox` in a session and open its **Config** tab, which warns about them.